**Twenty airline tasks, one trial: the command inside the sweep**

To compare models in Anthropic's "Picking the Right Model" workshop, the sweep wraps a single benchmark command. That command runs 20 tasks from the airline domain of Sierra's τ-bench for one trial, with the model under test as the agent and `anthropic/claude-haiku-4-5` as the simulated user it talks to. The workshop's setup guide, `TAU_BENCH_SETUP.md`, lists it under "Workshop run" as an invocation of `tau2 run`:

```bash
tau2 run --domain airline --agent-llm anthropic/<MODEL_UNDER_TEST> --user-llm anthropic/claude-haiku-4-5 --num-tasks 20 --num-trials 1
```